`aws kms create-key` creates the AWS KMS key for Claude customer-managed encryption keys (CMEK) from the AWS CLI. Save the key policy as `key-policy.json`, replace `<REGION>` with the key's region, and run:

```bash
aws kms create-key \
  --region <REGION> \
  --description "Anthropic CMEK" \
  --key-usage ENCRYPT_DECRYPT \
  --policy file://key-policy.json
```

Copy `KeyMetadata.Arn` from the output, since whoever adds the key in Claude needs that ARN. In the AWS KMS console, the ARN can be copied by opening the key under **Customer managed keys**.